A bioinformatics researcher's Linux workstation has several drives mounted. Claude reports that it has run out of room, and she doesn't know which drive to clean; she has been emptying folders at random.

Claude Code's disk-full messages name its temporary directory, where command output is saved, and that directory tells her where to look. On macOS and Linux, two shell commands diagnose it:

```bash
df -h /tmp/claude-501
df -i /tmp/claude-501
```

`df -h <dir>` shows which volume holds the directory and how full it is. `df -i <dir>` shows how many inodes are free; each file takes one inode whatever its size. She replaces `<dir>` with the directory her own message names, since `/tmp/claude-501` is only an example. After freeing space, inodes, or quota on that volume, she has Claude run the command again.